**The code-exchange `POST` from the Claude Office add-in**

The `POST` that exchanges an authorization code for tokens in the Claude for M365 add-in originates from the add-in frame, as a network capture on a test machine shows. For Vertex AI sign-in it goes to `oauth2.googleapis.com` and includes the `client_secret` of the organization's Google OAuth client. For an MCP connector it goes to that connector's authorization server and includes the `code_verifier`, the Proof Key for Code Exchange (PKCE) value generated locally by the add-in. Neither secret appears in any request to `pivot.claude.ai`.